Wei's services at a design studio are all written in JavaScript, and he would rather not add a Python script just to issue video-session entry tokens. He is looking for a version in his own language and wants to know if it differs.

The Session Join Pattern guide in the partner-built Zoom plugin, in Anthropic's knowledge-work-plugins repository, includes a Node.js generator for the Zoom Video SDK JWT, the signed token required to join. It uses the `jsonwebtoken` package:

```javascript
const jwt = require('jsonwebtoken');

function generateVideoSDKJWT(sdkKey, sdkSecret, sessionName, roleType = 1) {
    const iat = Math.floor(Date.now() / 1000) - 30;
    const exp = iat + 60 * 60 * 2; // 2 hours

    const payload = {
        app_key: sdkKey,
        iat: iat,
        exp: exp,
        tpc: sessionName,
        role_type: roleType // 0=participant, 1=host
    };

    return jwt.sign(payload, sdkSecret);
}
```

The function computes `iat` as the current time in seconds minus 30 and signs the payload with the SDK secret. One difference matters to Wei: the guide's Python example accepts optional `session_key` and `user_identity` values, and this Node.js function has no option for either.